`claude-pr-steward-watching` and `claude-pr-steward-is-working` are the two labels that PR Steward, Claude Code's agent for GitHub pull requests, adds to a pull request. The first is present while PR Steward watches the pull request. The second is present while it works. Once a piece of work ends, PR Steward removes `claude-pr-steward-is-working` and continues to watch the pull request.